**Web fetch: adding and removing it**

Web fetch affects prompt caching at the moment its status changes. Including this Claude API server tool in requests that did not have it before invalidates the cached system level and the cached messages level of the prompt. Taking it out of requests that had it produces the same two invalidations. Since the cache is layered as `tools` → `system` → `messages`, the system prompt and the conversation history are the content that such a change touches.